`requireCoworkFullVmSandbox` is a managed setting that an organization can turn on for Claude Cowork. Model Context Protocol (MCP) servers that a plugin adds, including its connectors, are usually outside Cowork's virtual machine (VM). With this setting on, as in some other setups, Claude might start them in the VM or contact them from it. Cowork's network settings then cover that traffic, and any host that isn't allowed gets blocked. Claude Desktop ignores the setting when the organization deploys it with its own model provider.